**Q: I'm writing a report of which features each role can use, built on the Anthropic Terraform provider's role permissions. I figure counting only rows like `chat` could miss access that comes from the catch-all rows. Is that a real concern?**

It is, and the documentation for the `anthropic_rbac_role_permissions` data source warns about it. A role can hold a blanket row, whose `action` is `capability_access_all` or `capability_access_all_ga`. A consumer that enumerates an RBAC role's per-feature grants should treat such a row as granting every product-feature entitlement it covers; otherwise it will under-report the role's effective access.

When expanding the rows, respect their limits. `capability_access_all` covers every product-feature entitlement except `inference_hooks_inspection`, `capability_access_all_ga` covers the stable-feature subset of those at permission-check time, and neither grants model-access entitlements.